**Q: To be helpful I also put the signed link in my tool's text output, next to the download metadata. Now Claude sometimes drops the file. Related?**

It can be. When a Claude connector tool returns a file through the experimental `io.modelcontextprotocol/files` extension, the URL belongs only in the download target under `_meta`. Elsewhere in the result, don't repeat the URL, its query string, a long value from that query string, a token from its path, or a header's value. Don't add any other signed link to your storage either.

A copy can cause Claude to leave the file out or to replace the result with an error. Describe the file in words instead:

```json
"content": [{ "type": "text", "text": "Offering q3-orders.csv for download." }]
```